**My agent has to build and edit a codebase inside a container image we maintain ourselves. Which Claude Managed Agents option suits that, and what's the catch?**

Use a self-hosted sandbox, which is an environment created with `config.type: "self_hosted"`. Bash commands, file operations and code then execute inside your own container, so the filesystem contents and the sandbox's network egress stay in your environment.

The catch is that this isn't a fully local setup. Tool inputs and outputs travel to Anthropic's control plane, since the model needs to see results. If the agent reads a source file or runs the build, that tool's output goes to Anthropic. The `web_search` and `web_fetch` tools also sit outside your container: they run on Anthropic's servers, as they do for `cloud` environments.